**Q: I've got my AnnData set up with system as a covariate. What model settings and epoch count does the bio-research plugin's sysVI example use?**

After the setup call, the sysVI workflow in the scvi-tools skill of Anthropic's bio-research plugin creates the model from the standard SCVI class with `n_latent=30`, `n_layers=2` and `gene_likelihood="nb"`, and then trains with `max_epochs=300`:

```python
model = scvi.model.SCVI(
    adata,
    n_latent=30,
    n_layers=2,
    gene_likelihood="nb"
)

model.train(max_epochs=300)
```

Although the workflow is about sysVI (System Variational Inference), this code builds an SCVI model. The system label, such as 10x or Smart-seq2, enters through the earlier call `scvi.model.SCVI.setup_anndata(adata, layer="counts", batch_key="sample", categorical_covariate_keys=["system"])`. A comment in the workflow notes that access to sysVI may differ by version and that the scvi-tools documentation gives the current API.